**Five mistaken beliefs about rolling back self-hosted Claude Managed Agents**

A rollback moves a self-hosted Claude Managed Agents deployment from the new release to the old release, the one that ran before the upgrade. Each belief below leads to a bad plan.

*"A failed upgrade calls for an immediate rollback."* Troubleshoot the failure first, since you might still be able to complete the upgrade. Rollback is meant for an upgrade that causes a problem you can't fix. If you use workload authorization grants, read their rollback rules beforehand, because going back can lose their credentials or revive access that you removed.

*"The database can be migrated backward."* The upgrade's migration can't be reversed. Your method, redeploying the old release or restoring a backup, follows from whether the old release can run on the migrated database.

*"Deleting `skills.store` makes the database acceptable again."* Releases 0.18.0 and earlier refuse the database once all of your servers have had that setting at the same time. Removing it later has no effect on the refusal.

*"The old server can reuse today's configuration."* It can't start with a setting that came from a later release, so it needs its pre-upgrade files. On Kubernetes, place the old server values file and each old sandbox values file in the top directory of the old release's archive. On Docker Compose, work with `.env` and `compose.config.yaml` in the old Compose directory.

*"The pre-upgrade files are safe as they stand."* They can hand back access that you took away later. The egress gateway is one case: if you turned it on after upgrading, turn it on in the old files as well, or sandboxes return to the network access that they had earlier.